A freelance developer building a parts-catalog service for Claude has two open questions. His customer plans to connect from a web page, and the lookup tool works best when the search tool is called first.

Both match conditional items on the deployment checklist for remote MCP servers in the `build-mcp-server` skill of Anthropic's `mcp-server-dev` plugin. CORS headers should be set if browser clients will connect, which is his case. The `instructions` field should be set if tool use needs hints, which also applies.

The skill's TypeScript scaffold shows `instructions` passed when the server is created:

```typescript
const server = new McpServer(
  { name: "my-service", version: "0.1.0" },
  { instructions: "Prefer search_items before calling get_item directly — IDs aren't guessable." },
);
```

In the FastMCP Python scaffold, the same hint goes in the `instructions` argument of `FastMCP(...)`.